Which Claude API feature suits a developer whose function calls have to be type-safe? The same one that suits a team building an agentic workflow, a tool with complex nested properties, or any tool whose parameters need validation. All four cases call for schema-conforming tool inputs, which come from setting `strict: true` on the tool definition. That setting enables strict tool use, whose guarantee covers responses that end with the stop reason `tool_use`.